**One agent on Opus 4.8, the rest on Fable 5**

Seeing a single agent switch to Opus 4.8 while its peers keep running on Claude Fable 5 is expected in a multi-agent session. A safety-classifier refusal moves only the agent that got it, so one agent's fallback should never be assumed to cover the whole session. An agent whose calls lack the configuration gets a refusal with no retry. The remedy is to put the fallback configuration on all agents' requests, subagent calls included.